**Claude Sonnet 5.6 feels slow for my use. A colleague says to just tell it in the prompt to stop overthinking. Is that the first thing to try?**

It's the second. Take the options in this order:

1. Set effort to `low` with `output_config={"effort": "low"}`. Effort is the request parameter that controls how much Claude Sonnet 5.6 thinks.
2. If responses still take too long, prompt the model to think less. This can lower quality, particularly on tasks that need reasoning.
3. Only when neither is fast enough, use Claude Sonnet 5.5 with thinking off, or stay on it if that's your current model.

For the third option, note the setting. Claude Sonnet 5.5 turns thinking off with `"between_tools"` instead of `"disabled"`:

```python
client.messages.create(
    model="claude-sonnet-5-5",
    max_tokens=4096,
    thinking={"type": "between_tools"},
    messages=[{"role": "user", "content": "..."}],
)
```